A support engineer is reading a colleague's Zoom diagnostics code and keeps meeting bare numbers and hand-written labels. She wonders whether the library has its own named values that the code could use.

It does. The Probe SDK Reference Map, part of the `probe-sdk` skill in the partner-built Zoom plugin for Claude (GitHub repository anthropics/knowledge-work-plugins), names seven key enums and constants for the Zoom Probe SDK:

```
RENDERER_TYPE
NETWORK_QUALITY_LEVEL
BANDWIDTH_QUALITY_LEVEL
PROTOCOL_TYPE
ERR_CODE
SUPPORTED_FEATURE_INDEX
BASIC_INFO_ATTR_INDEX
```

Two of them end in `_QUALITY_LEVEL`, one for network and one for bandwidth, and two end in `_INDEX`. The map lists the names without their values, so she looks up each member in the Probe SDK API reference at https://marketplacefront.zoom.us/sdk/probe/index.html before replacing anything.